# Postmortem: staging passed on Claude Haiku 5.5, production failed on Claude Fable 5.2

**Summary.** Our Claude API agent rewrites its first user message on every turn to refresh a status line. Staging ran on Claude Haiku 5.5 without errors. Production ran on Claude Fable 5.2 and returned 400 once thinking blocks were replayed.

**Background.** A thinking block's `signature` records the conversation that preceded it. The prefix check compares that record when the block is replayed, and `prefix_mismatch_behavior` (`"error"` or `"drop_block"`) selects the response to a mismatch. We left the field unset in both environments.

**Cause.** The unset default differs by model. Observed on 2026-10-14, Claude Haiku 5.5 only recorded a `thinking_mismatch_allowed` entry for an edited history. Observed on 2026-11-25 on the Claude API, Claude Fable 5.2 returned a 400, whether or not the preserved-thinking beta header was sent. Claude Fable 5.2 and Claude Mythos 5.2 enforce the check for every account and offer no record-only mode, so only `"drop_block"` gets an edited history through.

**Why experience misled us.** The agent had earlier run on Claude Fable 5.1, where a 400 is possible but not certain. The absence of record-only mode is the one difference: everything else about the Claude Fable 5.1 prefix check holds for both 5.2 models. The edit had been failing the check all along.

**Actions.**
1. Set `"drop_block"` on Claude Fable 5.2 as a stopgap, accepting the lost reasoning.
2. Append status updates instead of rewriting the first message.
3. Run staging with `"error"` so that edits fail visibly.
4. Treat Claude Opus 5.6 and Claude Sonnet 5.6 with the same caution: they are also checked on every account, although this has not yet been observed directly.